**Q: My Python helper for Enterprise Frontier Safeguards storage calls finds the refusal reason by searching the exception text. I'm porting it to Rust. Same trick?**

No, Rust needs a different approach. Enterprise Frontier Safeguards (EFS, in beta) lets you register and manage a customer-owned storage bucket through Claude's Admin API. When the API refuses one of those requests, the Python, TypeScript, C#, Go, Java, PHP and Ruby SDK calls fail with an error whose text carries the full response body, and the reason sits at `error.details.error_code`.

The Rust SDK's error text leaves the body out, so a text search finds nothing there. Call `error_code()` on the API error to get the code. The Rust Admin API methods also have to be turned on first:

```
cargo add anthropic --features admin
```